A painting contractor bought primer and tape for three houses on one unlabeled invoice and figures that dividing the total by three is close enough. The ap-processor skill in Anthropic's small-business plugin tells Claude not to spread a multi-job invoice evenly as a default. Its coding rules call an even split across three jobs "a fabricated allocation that will show up later as a margin number nobody can explain." Claude instead splits by line when the lines carry job references, or by the owner's allocation when the owner gives one, and records that allocation for the vendor's next bill. When the split is genuinely unknown, Claude codes the whole bill to the most likely job and flags it as unsplit.